The Jitter connector for Claude has five tools whose names refer to media, export and team libraries. The media upload pair is `create_media_upload` and `complete_media_upload`. The export tool is `get_export_url`. The team library tools are `listTeamLibraryTokens` and `manageTeamLibrary`. They are listed on the connector's Claude marketplace page, which describes Jitter as a motion design platform.